Background work in Claude Code on Amazon Bedrock, like writing session titles, can end up on the same model as your main conversation. This occurs once you choose the primary model yourself. The choices that count are the `--model` flag, the `ANTHROPIC_MODEL` environment variable and the `model` setting. It also occurs when the session starts on a model you configured through `ANTHROPIC_DEFAULT_MODEL`.